**My served-version history for plugins has gaps. What am I missing?**

*I've been rebuilding each plugin's timeline purely from `claude_plugin_served_version_updated` events in the Compliance API, on the assumption that every change shows up there.*

That assumption doesn't hold. A version can become the served version the moment it is created, and such a change may have no `claude_plugin_served_version_updated` record. To catch it, also read `claude_plugin_version_created` activities and check `became_served_version`, an optional boolean that may be null.

When it is true, the new version was served as soon as it was created. When it is false, the served version stayed as it was, and promoting this version later is recorded as `claude_plugin_served_version_updated`. A complete timeline merges both activity types from `GET /v1/compliance/activities`.